**When the System keychain isn't enough for the agent**

Sometimes a Mac has the corporate CA in its System keychain, yet the agent's inference requests or remote MCP connections still fail certificate verification in Claude Desktop on 3P (third-party inference). The agent is the Claude Code engine behind sessions. With Claude Desktop 4.16336.0 or later, the fix is handing it the private CAs as a PEM file, which it trusts in the Claude tab and local Code sessions once Claude Desktop has been quit and reopened. The file's path goes in Claude Code managed settings (`/Library/Application Support/ClaudeCode/managed-settings.json`), under `env`, as `NODE_EXTRA_CA_CERTS`:

```json
{
  "env": {
    "NODE_EXTRA_CA_CERTS": "/Library/Application Support/ClaudeCode/corp-ca.pem"
  },
  "parentSettingsBehavior": "merge"
}
```